**Q: We already have a list of allowed models in Claude Code, but there's one model we want off limits regardless. Is there a way to do that?**

Yes. Claude Code has a managed setting named `deniedModels`, and admins use it to block specific models. The block applies even when `availableModels`, the setting that holds your list of available models, allows the model in question. If both settings cover the same model, with `availableModels` permitting it and `deniedModels` naming it, the model is blocked. Anthropic's changelog describes the feature in one line: "A new managed setting blocks specific models, even when your list of available models allows them."